Memory corruption, injection flaws, authentication bypasses, and complex logic errors that pattern-matching tools typically miss are among the high-severity vulnerabilities that Anthropic's scanning product targets. Where a flaw depends on context and finding it requires understanding code across several files, Anthropic claims particular effectiveness. The product is Claude Security, whose scans in the Claude.ai app run on Claude Mythos 5.1.